The claude-quickstarts `browser-use-demo` from Anthropic runs inside a Docker container with five layers. At the top is a Streamlit interface, where the user interacts. Below it are the Claude API and the browser tool, through which Claude controls the browser. Playwright with Chromium comes next and performs the browser automation. The fourth layer is an XVFB virtual display, and the fifth is a VNC/NoVNC server that provides visual access.